A travel-planning site wants visitors to watch an itinerary agent's progress as it happens. The developer's first version asks the server for updates in a loop every few seconds, and the page feels jerky. Claude Managed Agents (beta header `managed-agents-2026-04-01`) offers a stream for this purpose: a session's events are delivered as server-sent events (SSE) from a GET request to `/v1/sessions/$SESSION_ID/events/stream`. With cURL the call uses the `-N` flag:

```bash
HEADERS=(
  -H "Content-Type: application/json"
  -H "x-api-key: $ANTHROPIC_API_KEY"
  -H "anthropic-version: 2026-10-21"
  -H "anthropic-beta: managed-agents-2026-04-01"
)

curl -N https://api.anthropic.com/v1/sessions/$SESSION_ID/events/stream \
  "${HEADERS[@]}"
```

The path is the session's events path with `/stream` added. The site's backend reads events such as `session.status_running`, `agent.message` and `session.status_idle` from the response and relays them to the visitor's page in place of the loop.